Only the Claude API offered quicker output token generation for Claude Opus 4.8 at the model's May 28, 2026 launch, and it did so as a research preview. The speed came at premium pricing. In Claude Code, the same option turned into the default on Claude Opus 4.8 for Max plan users as of that date. The name of the option is fast mode.